`sources.reply_mode` is a read-only attribute of `anthropic_beta_claude_tag_slack_channel`, the Anthropic Terraform provider's resource for a Slack channel set up for Claude Tag. It reports the settings level that `reply_mode`, the setting for how Claude takes part in the channel, comes from. When the channel stores a reply mode, that level is the channel. With `include_inherited=true` and no stored mode, it is `default`.